**The prompt cache countdown disappeared from my Claude Code prompt box in VS Code. My coworker still sees "12m" on hers. Was it removed?**

It hasn't been removed. Where the minutes appear depends on the VS Code extension's **New Look** setting. With New Look off, the clock icon displays the minutes left on the prompt cache, such as **12m**, which matches what your coworker sees. With New Look on, the icon stays hidden during the countdown, and you hover over the model name in the prompt box to see the minutes left.

One more New Look behavior can look like a bug: after you change the model, effort level, thinking, or fast mode, the countdown keeps going, but the minutes aren't shown until the next response.